To put a name to a conversation that ran on a user's machine, don't look for the email address in the transcript response. The Claude Compliance API (Claude Enterprise only) leaves `user.email_address` as `null` on every local session messages response, because that endpoint does no email lookup, so the `null` is not evidence of account deletion. The address comes from the list endpoint or from `GET /v1/compliance/apps/sessions/local/{session_id}`, joined on the `user.id` value inside the transcript's `session` envelope.